Before a manufacturer's finance tool bills departments for Claude, its developer wants proof that the per-project breakdown lost no rows.

The Usage and Cost Analytics API can supply a control total. Take the cost request grouped by `claude_project_id` and `tags.claude_project[cost_code]` (beta groupings for Claude Enterprise organizations with access to project tags, the labels on claude.ai projects) and send it again without either group-by value. With the Python SDK:

```python
client = anthropic.Anthropic()

rows = client.beta.organization.analytics.cost.list(
    starting_at="2026-11-01T00:00:00Z",
    ending_at="2026-12-01T00:00:00Z",
    limit=1000,
)

for row in rows:
    print(row.cost.amount)
```

One row comes back, totaling the full date range. Next, sum `amount` (`Amount` in C# and Go) over every row of the grouped report, across all of its pages. The sum should equal the control total, allowing for rounding in the last few decimal places. A larger gap needs investigating before billing.